# Case study: branching a saved Claude conversation

A prompt-testing tool lets people take a saved Claude Messages API conversation, cut it at some point and replay it under new conditions. The saved assistant messages include thinking blocks, whose `signature` field carries Claude's encrypted reasoning. Four kinds of branch raise different issues.

**Branching mid-response.** A tester cuts right after the thinking block, hoping Claude will write a fresh answer from that reasoning. The request now ends with a thinking block, and the API answers with a 400 error. A response that `max_tokens` truncated during thinking is a distinct case: the API accepts that block once a `user` message follows it.

**Branching with a new system prompt or tool list.** On models with preserved thinking, each block is tied to the system prompt, the tools and the messages ahead of it. The tool can't treat those blocks as independent of what preceded them.

**Branching into another account.** Blocks from some models are usable only in the producing account or one linked to it. The tool should record which account produced each conversation.

**Branching onto another platform.** The platform change alone is no obstacle, as signatures work across platforms, though the account and preserved-thinking limits still hold. Thinking blocks have stable status on each of these:

- Claude API
- Claude Platform on AWS
- Amazon Bedrock, and Amazon Bedrock (bedrock-runtime)
- Claude Models on Google Cloud (Anthropic managed) and Claude Models on Google Cloud (Google managed)
- Microsoft Foundry

Thinking blocks also qualify for zero data retention (ZDR), although Covered Models are subject to restrictions.